An eval suite, the test cases and graders used to score an agent, changes how a team handles new models, according to Anthropic's forward deployed engineering (FDE) team. The December 7, 2026 article on the team's playbook states: "With the eval suite in place, the team can treat a model upgrade as a routine change rather than a project." The playbook has owners run regression evals on every change to a live agent, and model upgrades are among those changes.